# Questions and answers about the MCP Transports Working Group

**What is this group?**
It is the Model Context Protocol (MCP) working group (WG) that evolves transport bindings and transport-adjacent protocol architecture, so that implementations stay interoperable, scalable, reliable and easy to operate across local and remote deployments.

**When was it chartered?**
The charter's changelog dated the initial charter 2026-08-23.

**Who leads it?**
A later changelog entry, dated 2026-11-06, noted that Shaun Smith and Kurtis Van Gent were listed as WG Leads in the group's roster.

**Where is the list of members?**
Current WG Members appear in the membership roster, which is the Members section of `GOVERNANCE.md` in the `modelcontextprotocol/transports-wg` GitHub repository.

**What is the group working on at the moment?**
Active work items are found in two places in that repository: the open pull requests and the `roadmaps/` directory.

**How does an idea move through the group?**
It passes through four steps. Someone first creates a core problem statement in the working group repository. Interested participants then work together to define a solution. The solution is reviewed and iterated on to address the WG's feedback. Finally, once the WG has reached consensus, the solution is presented to Core Maintainers as an SEP, the proposal form handled by MCP's SEP process.

**Does WG consensus alone change the specification?**
It does not. Additive spec changes need WG consensus followed by Core Maintainer approval, and breaking or fundamental changes need wider review as well.